**Q: I'd imported my cookies from another browser into Claude Desktop's built-in browser, and everything worked nicely. After an update I opened it and claude.ai had logged me out. Did the import break?**

**A:** The import didn't break; the sign-out was intended. Claude Desktop v4.16336.0, released on 2026-11-03, removed claude.ai from the sites that the built-in browser can import cookies for from another browser. Anyone who had imported claude.ai earlier was signed out of it in the built-in browser at the next launch. Running the cookie import again won't bring that claude.ai sign-in back, since the site is no longer one that the import covers.